A logistics chatbot provider wrote a nightly job that fetches past messages. Some fetches return a 404 error, so a developer wrapped them in a loop that keeps trying. The same messages fail every night.

For a platform offering Enterprise Frontier Safeguards (EFS) to its customers on Claude Platform, there are two cases in which retrying never clears a 404 error on reading a message:

* An access token can't read a message in the organization that carries the customers' traffic.
* No key or access token can read a message from a workspace that is linked to a user profile, or that was linked to one in the past.

The developer drops the retry loop for these cases. If the provider holds the bucket, the message's Transcript can be looked up there. If the customer holds the bucket, the customer reviews it.